**Worked Example: Designing a Claim-Review Agent**

Suppose a team has finished discovery on a claim review process and follows the design steps that Anthropic's forward deployed engineering (FDE) team published on December 7, 2026. The team and its systems are hypothetical; the method is the playbook's.

**Reimagine before designing.** The team asks what the end-to-end review should look like with an agent in it, expecting some steps to vanish, others to be added, and the flow perhaps to change. It considers early how workflows that depend on claim review will fit. Its target state names the agent's steps, the steps people keep, what reviewers will do differently, where a person checks the agent's work, and where a claim goes when the agent cannot handle it.

**Draw the architecture for the new workflow.** The design fixes triggers, tools, decision points, and escalation paths, and divides the work among sub-agents and tools. For composable patterns, the FDE team turns first to "Building effective agents."

**Derive the MCP servers.** These servers connect the agent to company systems. The team lists the reads and writes each step needs and groups them into servers, usually one per source system, so two source systems would normally mean two servers. Tools are shaped around the agent's tasks instead of mirroring every API endpoint.

**Write down what approvers will judge.** The acceptance criteria state entitlements (what the agent reads, what it writes to, what stays human-only) and interaction (the trigger, where output appears, and how users escalate or override). They also set human-in-the-loop checkpoints on high-risk or irreversible actions, critical errors, accuracy targets with sampling coverage and regression testing, and leading and lagging business metrics with a way to baseline each.